# `updateViaUpdatesHost` with a bootstrap URL on `config.claude.com` in Claude Desktop

`updateViaUpdatesHost` stopped deciding the update host for some deployments in Claude Desktop v3.6556.1 (2026-10-22). Where `bootstrapUrl` is on `config.claude.com` and `bootstrapEnabled` is not off, update checks use `releases.claude.com` whatever this managed key says. Earlier releases use `releases.claude.com` for those checks only with the key turned on.